Code quality and best practices, potential bugs or issues, security implications and performance considerations are the four areas Claude is asked to focus on in one sample pull request review. The same prompt points Claude to the code with this note:

```
Note: The PR branch is already checked out in the current working directory.
```

That prompt belongs to the basic "Claude Auto Review" workflow, the no-tracking example in the solutions guide for Claude Code Action.